**Isn't `sudo` the normal fix when a global npm install of Claude Code complains about permissions?**

*I've always put `sudo` in front of global npm installs. Any reason not to do the same for Claude Code?*

There are two reasons, and the advice is firm: do not run `sudo npm install -g` for Claude Code. First, it can lead to permission issues and security risks. Second, it breaks self-updating. When Claude Code updates an npm installation, it calls npm without `sudo`, so an installation that needs `sudo` cannot update automatically. Run the command as your normal user:

```bash
npm install -g @anthropic-ai/claude-code@latest
```

Should that produce permission errors, work through the permission-error troubleshooting guidance in the Claude Code docs.